MCP servers are the part of an agent platform that connects the agent's tools to a company's systems. Anthropic's forward deployed engineering (FDE) team designs them in three moves. It lists the reads and writes that each step of the workflow needs, groups those into servers, usually one per source system, and shapes the tools around the agent's tasks instead of mirroring every API endpoint. The playbook points to "Writing effective tools for agents" for more depth on tool design.